**Questions from a new member: custom connectors on Claude Team and Enterprise plans**

*Our Owner set up a custom connector. What is it, and is it ready for me?*
It is a link between Claude and a remote MCP server, a server on the internet that offers tools and data through the Model Context Protocol. After the Owner configures it, each member still connects individually. Open the connectors page, find the connector in the list, and click "Connect" to authenticate and begin using it with Claude.

*How do I recognize it?*
Usually by its "Custom" label. The exception is a connector whose URL is on a domain that matches a listing in the Connectors Directory, such as a Workato workspace URL. That connector shows the service's name and branding. It is still your organization's own, pointing at the exact URL the owner entered and using your server's tools, and nobody needs to remove or re-add it.

*Will Claude see my password?*
No, not in the OAuth process that custom connectors typically use. You sign in to the application and grant specific permissions, and Claude then works in the application on your behalf without ever seeing your actual password.

*Can I use it in some chats and not others?*
Yes. In the chat interface, click the "+" button on the lower left and then "Connectors." Your configured connectors appear with toggles that enable or disable each one per conversation.